Can a brewery's ingredient-ordering agent keep working in a workspace where Anthropic's staff no longer review safety findings? The developer builds on Claude Managed Agents and wants an answer before migrating.

That staff review is called Anthropic Human Review. With it off, Claude Managed Agents runs sessions only when three conditions hold together, and any one of these situations blocks them:

- The brewery reaches Claude Platform through a cloud provider instead of directly.
- The workspace doesn't use Enterprise Frontier Safeguards (EFS), the option for bringing your own storage and doing your own review, for the brewery's own organization. Using EFS to offer it to customers doesn't qualify.
- The workspace has a user profile attached.

The brewery uses Claude Platform directly with EFS for itself, but the target workspace has a user profile attached, so sessions won't run there. A workspace with review on avoids these limits.